**How do I write a downloaded file to disk in Java?**

*Okay, so I can call `client.files().download(...)` in the Anthropic Java SDK, and something comes back. How do I get it onto my filesystem, overwriting last run's copy?*

What comes back is a binary `HttpResponse`. Open it in a try-with-resources block and pass `response.body()` to `Files.copy`, with `StandardCopyOption.REPLACE_EXISTING` to overwrite an existing file. Below, `client` is your `AnthropicClient`, `params` holds the download parameters, and `path` is the destination.

```java
import com.anthropic.core.http.HttpResponse;
import java.nio.file.Files;
import java.nio.file.Paths;
import java.nio.file.StandardCopyOption;

try (HttpResponse response = client.files().download(params)) {
    Files.copy(
        response.body(),
        Paths.get(path),
        StandardCopyOption.REPLACE_EXISTING
    );
} catch (Exception e) {
    System.out.println("Something went wrong!");
    throw new RuntimeException(e);
}
```